A support operations lead notices her company's AI agent giving a wrong answer. To get it corrected she has to contact the vendor and wait, and she wonders whether she will ever be able to handle it herself.

That was the arrangement for Delight.ai customers when Clara Park of Sendbird's AI/ML team spoke to Anthropic: they had to come to Delight.ai to diagnose a problem and deploy a fix. Park described a planned direction to change this, which the team calls Zero-Touch Improvement and she summed up as "AI improving AI." In that design the agent learns continuously, customers can see what is going wrong and why, and fixes happen with no human in the loop. Of diagnosing and deploying fixes, she said, "We want them to own that themselves."